A program director at a refugee resettlement nonprofit must fill a caseworker position, and the organization has no recruiter. He also fields the same staff questions about leave and expenses week after week.

Hiring is one of the areas covered by the ready-made skills in the Claude for Nonprofits plugin, which Anthropic installs for every verified nonprofit. Under the heading "Build the team behind the mission," Anthropic lists what the skills can do. They can write the job post, the interview guide, and the scoring rubric for candidates. Once someone accepts, they can plan the new hire's onboarding. They can also answer staff questions from the organization's own handbook, which speaks to the director's recurring questions. He begins by giving Claude the organization's context and then uses these skills.